A parking app turns each typed street-sign rule into a yes-or-no answer with one tiny Claude request. After the developer attached a stronger model as an on-call helper, prompt tokens per request jumped, though the logs show the helper was never called.

The extra tokens are the definition of the advisor tool, the beta feature that lets a working model (the executor) consult a frontier model. The definition is about 1,000 prompt tokens on every request that includes the tool, whether or not the executor consults.

Short, single-request tasks like these lookups feel the overhead most. A multi-turn agent loop with prompt caching pays for the definition at the cache-read price after the first request; that price differs by model. For the parking app, the developer should measure the consult rate and leave the tool off these requests if it goes unused.